**Worked example: a reseller agreement bound for a company-wide list**

Suppose a lawyer uses the commercial-legal plugin from anthropics/claude-for-legal with matter workspaces enabled and a matter active. She submits a document titled "vendor agreement" and asks that the memo be posted to a company-wide list. Here is what the plugin's vendor-agreement-review skill instructs Claude to do.

**Matter files.** Because workspaces are enabled, Claude reads the active matter's `matter.md` for matter-specific context and overrides. The memo is saved in that matter's folder:

```
~/.claude/plugins/config/claude-for-legal/commercial-legal/matters/<matter-slug>/
```

Her team handled a similar contract under a different matter, but Claude must leave those files unread unless `Cross-matter context` is `on`.

**Destination.** The skill counts a company-wide list among the destinations that waive privilege protection, so this one looks outside the privilege circle. Claude flags the problem and offers three options: the privileged version for legal only, a sanitized version for the broader channel, or both. It should not silently add a privileged header and then help paste the memo where that header gives no protection.

**Side.** The title suggests a purchasing-side contract, which is the skill's typical use, but the document describes a reseller arrangement. Reseller agreements, like partnerships and revenue shares, are cases where the side may not be obvious, so Claude asks whether the company is the vendor or the customer. The lawyer explains that the document is the company's own template, sent to a vendor under the reseller arrangement. The skill treats that situation as sales-side, so the `### Sales-side playbook` section applies rather than the purchasing-side one.